**Annotated prompt: instructions for a coding agent with three Claude tools**

An application offers Claude the text editor tool (views and modifies text files), the bash tool (`bash_20250124`, shell commands that the application runs locally) and the code execution tool (Anthropic's sandboxed container). Here is one possible set of instructions, with the reason for each line.

```text
1. Change repository files with the text editor tool, then run them with bash.
2. Bash is the local session. Code execution is a separate sandbox.
   Files and variables in one do not exist in the other.
3. In bash, never open vim or less, or run anything that asks for a password.
4. In bash, use command-line programs only.
5. Build with: npm install && npm run build
   Test with: pytest && coverage report
```

**Line 1** describes how the two tools pair up: one makes the edit, and the other carries the request to run the result.

**Line 2** exists because the local bash session and Anthropic's container are two execution environments with no shared state. When both are on offer, the prompt should help Claude distinguish them.

**Line 3** reflects a hard limit. A bash tool session cannot run any command that waits for input on stdin.

**Line 4** covers the other limit on program type: the session is command-line only, and GUI applications are unsupported.

**Line 5** shows the usual command style, in which several steps travel in one request. Pipes work the same way, as in `find . -name "*.py" | xargs grep "pattern"` for searching code or `ps aux | grep python` for looking at processes.

The prompt does not replace validation. The application should treat every requested command as untrusted input and run the session in an isolated environment.